The environment variable `AWS_BEARER_TOKEN_BEDROCK` must be absent for the SDK client to sign requests to Claude Managed Agents on Amazon Bedrock (beta) with your AWS credentials. Those credentials belong to an IAM role. Bearer tokens, which are used with Claude in Amazon Bedrock (`bedrock-mantle`), do not work with Claude Managed Agents. On a machine already configured for `bedrock-mantle`, unset the variable before creating the client.